Students using a language-practice app have weeks-long chats that the Claude API now refuses, reporting a 400 error that a `thinking` block (Claude's earlier reasoning, sent back in the history) "is bound to a different conversation." The developer wants those chats to resume without writing code that cuts pieces out of stored transcripts.

A beta setting fits this goal. Send the `thinking-binding-controls-2026-08-01` beta header and set `thinking.block_binding.prefix_mismatch_behavior` to `"drop_block"`:

```json
"thinking": {
  "type": "adaptive",
  "block_binding": {"prefix_mismatch_behavior": "drop_block"}
}
```

Using it once isn't enough. The header and the setting go on the retry and on every later request in that conversation. On Claude Sonnet 5.5 and Claude Haiku 5.5, `block_binding` works only with `thinking: {"type": "adaptive"}`, as shown above. Without the header, the field itself causes a 400 ending in `block_binding: Extra inputs are not permitted`.